**Four wrong assumptions about context editing and compaction (beta) in the Anthropic C# SDK**

*"Everything in the beta namespace starts with `Beta`."* In Anthropic 13.1.0, `Anthropic.Models.Beta.Messages` contains several unprefixed types. The request classes `MessageCreateParams` and `MessageCountTokensParams` are among them, along with `Speed`, `Display`, `Effort` and helper unions like `Tool` and `ContentBlock`. The unprefixed `ContentBlock` is not the type of a beta response's blocks, which is `BetaContentBlock`.

*"Both namespaces can be imported side by side."* Plain `using` directives for `Anthropic.Models.Messages` and its beta counterpart leave the compiler unable to resolve the unprefixed names, and it reports CS0104. Importing the beta namespace alone is safest. Mixed files add `using NonBeta = Anthropic.Models.Messages;`, after which `MessageCreateParams` means the beta class and `NonBeta.MessageCreateParams` the other one.

*"A compaction block proves success and is fine to print."* The block, a `BetaCompactionBlock`, has a null `Content` when compaction failed. When `Content` is present it can hold secrets, so code should test it for null and neither display nor log it.

*"Cleared-token counts are in the content blocks."* They are reported on `ContextManagement`, a separate and nullable field of `BetaMessage`.

This snippet applies the last two corrections to a response `resp` from `client.Beta.Messages.Create`:

```csharp
foreach (BetaContentBlock block in resp.Content)
    if (block.TryPickCompaction(out BetaCompactionBlock? compaction))
        Console.WriteLine($"compacted: {compaction.Content is not null}");

if (resp.ContextManagement is { } ctx)
{
    foreach (var edit in ctx.AppliedEdits)
        Console.WriteLine($"cleared {edit.ClearedInputTokens} tokens");
}
```